**Safety practices for third-party connectors in Claude**

Third-party connectors in Claude, those built by someone other than Anthropic, call for the same precautions whether they are labeled Verified, Community or Custom. Users should:

- Connect only to servers from developers and organizations they trust.
- Carefully review the permission scopes requested during authentication.
- Monitor for unexpected changes in tool behavior.

Monitoring matters because the developer controls the connector's tools and can change them at any time.